Using the `ant` CLI in place of an SDK works for Claude Models on Google Cloud (Anthropic managed), and you should install or update it to the latest version first. A version without support for the offering ignores the `ANTHROPIC_GOOGLE_CLOUD_*` variables that name your project and workspace. One of two things then happens: the request goes to the Claude API with any other credential you've set up, or it fails with an authentication error.